For an engagement letter or a pitch, a banker gets a one-page summary of the buyer universe. An Excel workbook accompanies it, in which strategic buyers and financial sponsors each have a tab sorted by tier, the highest-priority Tier 1 buyers have contact mapping, and summary statistics count total buyers by tier and by type. The summary page and the workbook together make up the output of buyer-list, a skill in the Investment Banking plugin published in Anthropic's anthropics/financial-services repository.